**Q: A user says they attached a spreadsheet, yet the `cowork_remote` transcript shows no trace of it. Where did it go?**

Look at the chat record. When a chat in the unified Claude experience continues in a cloud session, the Compliance API (Claude Enterprise only) returns that session in the remote session list as `cowork_remote`. User messages in the remote session leave out attached files and long pasted text, and they usually don't indicate that either exists. The chat lists them in `files`.

To retrieve such a chat, including the part that ran in the cloud, use the chat endpoints (Get chat messages). Exporting both chats and remote sessions gives you most of that work twice. Keep both records anyway, since each can hold content that the other lacks.